Coaches at a diabetes management program like the product's built-in summaries so much that, when the app is slow, they paste patient glucose logs into their personal Claude subscriptions. They reason that the company "has an agreement with Anthropic."

The agreement doesn't reach that far. The app runs on the Claude API under HIPAA readiness, which lets an organization with a signed Business Associate Agreement (BAA) process protected health information (PHI) through eligible API features. Claude Free, Pro, Max, and Ultra are consumer plans and are excluded.

Two tools that the engineers use are excluded as well. Claude Code is not covered under HIPAA readiness. Usage through the Claude Console interface isn't covered either: enabling HIPAA readiness from Console settings is supported, but processing PHI through the Console is not covered. Patient logs should go only through the app's API integration.